An application that rewrites old turns should expect those edits to be examined when it targets Claude Opus 5.6 or Claude Sonnet 5.6, regardless of the account making the Claude API call. Nobody has yet confirmed this through direct observation on the 5.6 pair, but the stated rule puts them alongside Claude Fable 5.2 and Claude Mythos 5.2. What examines the edits is the prefix check, the part of preserved thinking that tests whether content ahead of a replayed `thinking` block was changed.